Running Claude Managed Agents sessions through self-hosted workers, the processes that poll an environment's queue and execute tool calls in your own sandbox, depends on one beta header. The requirement exists for a feature still in beta on all models, across the Claude API and Claude Platform on AWS. It holds for always-on workers that poll continuously and for webhook-triggered workers that wake on `session.status_run_started`. The header to use is `managed-agents-2026-04-01`.